Setting up a ledger for a newly formed crypto company, a finance manager needs a checklist of the accounts to have in place. The tres-erp-rule-suggestions skill in the TRES Finance plugin lists what every organization needs at least. Inventory accounts come per asset in `by_asset` cost basis mode or per wallet in `by_wallet` mode. A gain account uses the INCOME or OTHER_INCOME type, and a loss account uses EXPENSE or OTHER_EXPENSE. A fee account of EXPENSE type covers gas and network fees. Income accounts (staking rewards, revenue) and expense accounts (operations, payments) follow the tags present, tags being activity labels on transactions. A clearing account of ASSET type is conditional: it is needed if clearing tags such as SWAP or BRIDGE exist in the organization's data.